The Tasks and Events Working Group is a Working Group of the Model Context Protocol (MCP) community. It has two missions. The first is to continue developing Tasks, which is MCP's existing foundation for durable asynchronous execution. The second is to define how MCP servers proactively notify clients when state changes. Its charter covers both missions, so one group carries the work on Tasks and the work on server-initiated events.